Exactly one audit entry, naming who did it, must be written whenever an order's status changes in the sample shop of Anthropic's claude-cookbooks repository. Two neighbouring requirements say that no quantity may be lost when line items are merged, and that an edit to one order must leave every other order unchanged because each owns its data. All three appear under the "Orders" heading in the `RULES.md` of tinyshop.